The `sequence-load` skill in the Apollo plugin for Claude Code and Cowork includes a confirmation point between previewing candidates and enriching them. It tells Claude to ask, "Add these [N] contacts to [Sequence Name]? This will consume [N] Apollo credits for enrichment." The bracketed placeholders stand for the number of contacts and the name of the Apollo.io outreach sequence. Claude is instructed to wait for the user's confirmation before proceeding.